**Q: If the agent forgets the `<plan>` tags, the Cookbook's plan extractors just give up, right?**

No, they have a fallback. In the Claude Cookbook chief of staff notebook (September 2025, Claude Agent SDK for Python), `extract_plan_from_messages`, `extract_plan_from_write_tool` and `extract_plan_from_claude_dir` recover plans produced in plan mode (`permission_mode="plan"`). Each first looks for text inside `<plan>` XML tags, which counts only when it is longer than 200 characters by default. Without a tagged plan, a helper accepts the raw content if it is longer than `min_fallback_length`, which defaults to 500 characters. Anything shorter yields `(None, None)`. The message helper shows the order:

```python
plan = extract_plan_from_xml(combined_text)
if plan:
    return plan, "message stream"
if len(combined_text.strip()) > min_fallback_length:
    return combined_text.strip(), "full message content (fallback)"
return None, None
```